Kwame is writing a small wrapper for his company's internal admin tool. It takes two values, a group and a person, and he is unsure which goes in the URL and which in the payload.

For the Claude API's Add RBAC Group Member endpoint, which puts a User into an RBAC Group, the split is simple. The group's ID is the string path parameter `rbac_group_id`. The ID of the User to add is the string body parameter `user_id`.

```
POST /v1/organizations/rbac_groups/rbac_group_012rppKaSVsmTo6NqRDXQXNF/members

{"user_id": "user_01WxYzAbCdEfGhJkMnPqRsTu"}
```

The person is identified by User ID; the email appears in the response and is not a request parameter. Kwame's company must be a Claude Enterprise organization to use the RBAC Groups API, and groups with source type `"scim"`, provisioned by an identity provider, cannot be changed this way.